A security engineer at an online travel agency won't grant an outside company access to her AWS account until she has seen exactly what it can do. She planned to list the permissions by hand after deployment.

She can read them first. Enterprise Frontier Safeguards (EFS), in beta on Claude Platform, offers customer-owned storage, which keeps a workspace's Sealed Safety Data in a bucket in your own cloud account. For Amazon S3, the **Create in AWS** step of the **Connect storage** dialog in the Claude Console provides a setup file, either a CloudFormation template or a Terraform file. That file spells out the full policy of each role, including every action and every condition. She should review the file before she runs it, since it is where the complete permissions are written down.